**Q: I need Claude Code credentials for a CI job. If I run `claude setup-token`, it stores the token somewhere I can grab later, right?**

It doesn't store it. `claude setup-token` is the right command for the job, since it generates a long-lived OAuth token intended for CI and scripts. However, Claude Code only prints the token to the terminal and does not save it, so copy it from the output when it appears:

```bash
claude setup-token
```

Keeping the token somewhere your CI job or script can use it is your step.